Usage graphs at a landscaping estimate company come from a metering proxy, and every developer's terminal sends Claude API calls through it by way of `ANTHROPIC_BASE_URL`. One developer is about to do organization admin work in that same terminal, already logged in under an `admin` profile of the `ant` CLI.

With the variable still set, the proxy would receive the `org:admin` OAuth token used for Claude Platform's Admin API. She clears it before the export:

```bash
unset ANTHROPIC_BASE_URL
export ANTHROPIC_AUTH_TOKEN=$(ant auth print-credentials --profile admin --access-token)
```

This has a side effect that outlasts the task. Until `ANTHROPIC_BASE_URL` is set again, calls from that shell skip the proxy or gateway it named, so her ordinary test requests would bypass the metering. When the admin work is finished, she unsets `ANTHROPIC_AUTH_TOKEN` and then either restores the variable or closes the shell.